**Question:** I'm putting together a timeline of Claude API features for a talk. When did guaranteed schema conformance first ship, and could anyone just switch it on?

**Answer:** It shipped on November 14, 2025, as a beta called structured outputs, which guaranteed that Claude's responses conform to a schema. Two conditions applied at launch. A request had to carry the beta header `structured-outputs-2025-11-13`, and it had to use one of the two launch models, Claude Sonnet 4.5 or Claude Opus 4.1. Watch the dates on your slide: the header ends in 11-13, while the launch was on the 14th. A second milestone came on January 29, 2026, when structured outputs left beta on the Claude API for Claude Sonnet 4.5, Claude Opus 4.5 and Claude Haiku 4.5, while remaining in beta on Amazon Bedrock and Microsoft Foundry.